**Auto mode from February 16, 2027 in Claude Code**

Auto mode, the Claude Code permission mode in which a classifier reviews actions instead of prompting you, needs two things to keep working from February 16, 2027. Update Claude Code to v2.1.345 or later, and check that your sessions use server-side classifier review, where Claude Code asks the server to check actions. If you don't, you can see a permission prompt or a denial for actions that auto mode would check.